**Which values can I give `inference_geo` on a Managed Agents agent? Country codes, region names, something else? And does it work with every model?**

Only two values are accepted: `"us"` and `"global"`. In Claude Managed Agents, `inference_geo` pins the geography that serves the agent's model requests, and it is a field of the `model` object:

```json
{"id": "claude-opus-5-6", "inference_geo": "us"}
```

It doesn't work with every model. Setting `inference_geo` on a model that doesn't support geographic inference pinning returns a 400. The value is also checked against the workspace's allowlist, `allowed_inference_geos`, starting when the agent is saved. If you leave the field unset, each model request follows the workspace's default inference geo at the time it is served.